Whichever cloud a team uses to reach Claude, it may want token spend and latency visible in the observability platform that it already has. One API allows that across the board. It is traceable on all models through the Claude API, Microsoft Foundry, the Anthropic managed and Google managed versions of Claude Models on Google Cloud, Claude Platform on AWS, Amazon Bedrock and Amazon Bedrock (bedrock-runtime). That API is the Messages API, and the tracing standard is OpenTelemetry, which most observability platforms support.